Every drift, risk and concentration figure is read against whatever proxy replaces an unresolved holding, which is why Claude is told not to pick one even when invited. An advisor's "you choose" authorizes a substitution without making it. Claude's reply shows what the security search returned, describes each candidate and points out that excluding the position requires no selection; pressed again, it says so plainly and asks once more. Nothing is resolved until the advisor names or excludes. The instruction appears in portfolio-rebalance-review, part of Anthropic's Claude for Financial Advisors plugin.